**`--autocompact <auto|tokens>` in Claude Code**

The `--autocompact` flag sets the auto-compact window for one Claude Code session and leaves your saved settings unchanged. Its value is either `auto` or a token amount, and it accepts the same values as the in-session `/autocompact` command. The example below sets a window of `500k` tokens.

```bash
claude --autocompact 500k
```

Using the flag requires Claude Code v2.1.221 or later.